An agency owner must quote a client for a branded Zoom meeting window on Windows, and the client's staff use modest laptops. He wants rough figures for time and processor load under each option.

The partner-built Zoom plugin in the anthropics/knowledge-work-plugins repository compares three approaches in its Meeting SDK (Windows) skill. SDK-rendered, where the SDK draws the video, has minimal rendering effort, low code complexity and low CPU use because the SDK uses D3D (Direct3D), and it takes hours to implement. Self-rendered, where the app draws raw frames, has high rendering effort and high complexity, higher CPU use unless GPU-accelerated, and takes days. Hybrid, which combines them, is medium on effort, CPU and complexity, and its time is given as "Hours + targeted raw data".

By the skill's estimates, a plain branded window with no pixel-level processing fits the SDK-rendered option and a quote measured in hours.